**Shutting off a host Claude can currently reach**

A video editing company is retiring an old upload service. Claude can still send requests to it from the production channel, and the team's developer wants those requests refused.

He adds a block entry, a domain entry on a Claude Tag Bundle that refuses requests to a host Claude could otherwise reach. In Python, with the Claude Tag API (beta, Claude Enterprise organizations only):

```python
client = anthropic.Anthropic()

domain = client.beta.organization.claude_tag.bundles.domains.create(
    "capp_011CZkZjLP1cWxj5EtMmdgbq",
    match={"hosts": ["uploads.example.com"]},
    action={"type": "block"},
)

print(domain.id)
```

The first argument is the Bundle's `capp_` ID. Naming the host is enough, because a block entry matches every port, method, and path by default. It doesn't cover every route, such as Claude's fetch tool, and a channel's Bundle can allow a host that its workspace's Bundle blocks.